Suppose a script needs the contents of a file uploaded in Claude Enterprise, along with the messages in the related chat. Through Anthropic's Compliance API, it calls the chat, message, and file endpoints using a Compliance Access Key that carries `read:compliance_user_data`. If the script only needs to know that the upload happened, who made it, and when, a different part of the API answers. That part is the Activity Feed, which logs events and holds no prompt text or model responses.